**Q: My HubSpot contacts come back without phone numbers. Is that because I left out `properties=`?**

Yes, a request without `properties=` returns only HubSpot's default properties, and `phone` is not one of them for contacts. Contacts return `hs_object_id`, `createdate`, `lastmodifieddate`, `email`, `firstname` and `lastname`. Companies return `hs_object_id`, `createdate`, `hs_lastmodifieddate`, `name` and `domain`. The modification date is named differently on the two types: `lastmodifieddate` on contacts and `hs_lastmodifieddate` on companies. The hubspot-api skill's endpoint reference in Anthropic's claude-tag-plugins repository treats the defaults as a starting point and advises always passing `properties=` explicitly in real usage.

```
GET /crm/v3/objects/contacts?properties=email,firstname,lastname,phone
```